`k12-lesson-plan-creation`, Anthropic's K-12 lesson-building skill, lists cues for routing a request to a subject. Math cues include CCSS-M codes and IM (Illustrative Mathematics). ELA cues include CCSS-ELA codes (RL/RI/RF/W/L). Science is signaled by phenomena, NGSS Performance Expectations and OpenSciEd. Social studies is signaled by the C3 inquiry arc and state social-studies standards. Ordinary topics count as well, such as fractions, phonics, chemistry or civics.